An operations manager at an advisory firm keeps a list of the software his advisors use, with one line describing each item. An advisor has asked to add a plugin from Anthropic's Claude marketplace that relates to the CAIS platform, and the manager needs to write down what kind of product it is and where it lives.

The plugin is CAISey, and its Claude marketplace listing supplies the description. According to that listing, CAISey is "an AI-assisted research and information tool embedded directly into the CAIS platform." That wording answers both of his questions. Its function is research and information, carried out with AI assistance, and its home is the CAIS platform itself. For his list, he can write that CAISey, as described by its listing, is an AI-assisted research and information tool built into CAIS.